**Q: Parsing a judge model's verdict as XML. Any gotchas?**

Yes: literal tags inside the judge's free-text explanation can break the parser. The Claude Cookbook guide "Retrieval augmented generation" (July 2, 2024) recorded this with Claude 3.5 Sonnet grading generated answers against reference answers. On two questions, its explanation quoted tags such as `<thinking>`, `<answer>` or `<examples>`, and the run logged:

```
ERROR:root:XML parsing error: mismatched tag: line 13, column 2
```

The second error had the same message at a different position. Reported accuracy was 1.0000 after 10 questions and 0.9000 after 20, even though the judge wrote `<is_correct>true</is_correct>` for every question from 11 to 20. That gap of two answers matches the two parsing errors, so compare parse failures with the raw verdicts before trusting the score.